**Q: My assistant needs current facts from the internet and also our remote MCP server. Did Anthropic cover both with one Claude API feature?**

Two different launches in May 2025 covered those needs. For current facts, the web search tool launched in the Claude API on May 7, 2025, allowing Claude to access up-to-date information from the web.

For your server, the MCP connector launched in beta on May 22, 2025. It allowed you to connect to remote MCP servers directly from the Messages API.

So the split follows where the information lives: the web search tool was for information out on the web, and the MCP connector was for reaching a remote MCP server such as yours. An assistant with both needs maps to both features.